**Decision guide: operator, derived field or uncompilable?**

When Claude compiles a policy in the Claude Cookbook guide "Content policy enforcement with Claude", each prose clause needs a destination. The compiler must either express the clause as rules over the extraction schema (the typed fields pulled from content) or declare explicitly that the fields cannot capture it. The compiler prompt sets an order of preference and prohibits inventing fields. The examples below come from the guide's synthetic ad policy, which is not compliance guidance.

**Can a comparison on an existing field decide it? Use an operator.** This is the first choice. If the clause names several values, such as alcohol and gambling, it becomes one `in` rule and not a copy per value. If it states several requirements, each becomes a separate rule.

**Does it need judgment about the content? Use a derived field.** A derived field is a model-judged boolean whose `judge` instruction poses a precise yes/no question. In the sample compile published on August 13, 2026, Claude created 6 of them, including `guaranteed_winnings_or_risk_free_bet_claim`, `credit_terms_shown`, `responsible_drinking_message_present` and `depicted_person_apparent_under_25`.

**Is neither possible? Mark it uncompilable.** The clause goes into the `uncompilable` list with `policy_ref`, `policy_text` and a `reason`, so it is surfaced and not lost. The sample compile showed two different causes:

| Clause text | Why no rule was produced |
|---|---|
| Gambling advertisers must hold a valid gaming license in every state the campaign targets | Checking it takes an external lookup of licenses |
| "21+ preferred" | It is a stated preference, so no violation exists to check |